**Client authentication and the federation rule are configured separately**

Client authentication is how a Linked billing app (Claude Platform, beta) proves that a request to `auth.claude.com`, Anthropic's authorization server, comes from it. It is distinct from the operator service account's federation rule, which lets the back end call the Claude API as that account. The two can expect different audiences: a federation rule with a blank audience usually doesn't match the app's **Expected audience**, and the back end then needs two JWTs.